At a design agency, the operations lead pulls up the configuration for one Slack room where Claude works and finds several values blank. She wonders whether those options are switched off. They are not set on that channel, which is different. Get Slack Channel, part of the Claude Tag endpoints in Anthropic's beta Organization API, returns one channel with its settings:

```
GET /v1/organizations/claude_tag/slack_channels/{id}
```

By default, `settings` shows only what the channel itself stores. A null there means the channel has no value of its own and inherits one. To see what is really in force, she repeats the request with `include_inherited=true`. In that form, `settings` holds what applies in the channel after the settings levels above it have been taken into account.